`ExpiresInSeconds`, the Anthropic Go SDK field that gives a Claude Files API file its expiry, is fixed at upload time. It is passed in `anthropic.FileUploadParams` to `client.Files.Upload` (SDK 1.65.0 or later, no beta header), and the expiry can't be changed afterward. A file uploaded with a value of 86,400 seconds keeps that expiry; it can't later be extended or shortened.